The `#next_page` method returns the following page of a Claude API list result in the Anthropic Ruby SDK, and `#next_page?` reports whether one exists. Together they give more granular control than the auto-paginating iterator `auto_paging_each`. The usual pattern processes `page.data` inside a `loop`, breaks when `next_page?` is false, and otherwise reassigns `page`.

```ruby
anthropic = Anthropic::Client.new
page = anthropic.messages.batches.list(limit: 20)
loop do
  page.data&.each { |batch| puts(batch.id) }
  break unless page.next_page?
  page = page.next_page
end
```